**Q: Planning a sprint. How much time should I set aside for rewriting prompts when we swap Claude Opus 4.8 for Claude Opus 5?**

A wholesale rewrite shouldn't be needed, since Claude Opus 5 performs well out of the box on existing Claude Opus 4.8 prompts. Some behaviors, such as response length and narration during agentic work, often need tuning, so check those.

Do reserve time for effort, the parameter that controls how much the model thinks. Effort defaults inherited from a prior model should go through a new effort sweep, meaning that you run your own evals at each level and compare the results. Begin at the Claude Opus 5 default of `high`, then see where `low` or `medium` keeps quality and where demanding coding or agentic work calls for `xhigh`.